**Every customer brings a different AI app**

The maker of a note-taking service keeps receiving the same request: "Let my assistant read my notes." Each customer names a different AI application, and the two-person team cannot design a separate integration format for all of them.

Model Context Protocol (MCP) addresses this kind of problem. It is an open protocol that standardizes how applications provide context to large language models. The usual comparison is a USB-C port for AI applications: one unified way to connect AI models to different data sources and tools. With MCP, AI systems can maintain consistent context across interactions and reach external resources in a standardized manner.

The team can offer the notes through MCP instead of through private formats. The protocol's documentation is at https://modelcontextprotocol.io/.